An expired or invalid Zoom auth code shows up as error 4733 or 4734 and calls for restarting the consent flow. Wrong client credentials or the wrong app produce 4702 or 4704, the invalid client errors. A redirect mismatch is 4709, and the remedy is to correct the redirect URI exactly. When scopes are missing, add them and authorize again. The partner-built Zoom plugin for Claude collects these cases in the Fast Decision Tree of its OAuth runbook.